**Q: Who leads the MCP Progressive Disclosure WG?**

Four people hold the initial term in this Model Context Protocol working group, which explores how to organize primitives beyond flat lists:

| Role | Name | Organization | GitHub |
| - | - | - | - |
| Facilitator | Tapan Chugh | University of Washington | @chughtapan |
| Facilitator | Sam Morrow | GitHub | @SamMorrowDrums |
| Maintainer | Cliff Hall | Futurescale | @cliffhall |
| Core Maintainer | Kurtis Van Gent | Google | @kurtisvg |

Chugh and Morrow share the facilitator role, Hall serves as maintainer, and Van Gent is the core maintainer in the leadership of the MCP Progressive Disclosure Working Group.